**When provisioning stops at the skill upload**

A failure at the skill step of provisioning points to a naming or frontmatter problem. Three conditions have to hold. The `name` field in the SKILL.md frontmatter is lowercase and hyphenated. The `description` field is not empty. The folder name used for the upload is identical to the `name` value. For the Research Desk workshop, Anthropic's Claude Managed Agents sample in the anthropics/cwc-workshops repository, the value that both the folder and the frontmatter must carry is `edgartools-sec-data`.